**Checking whether a team member is ready**

An engineering manager wants a new hire, formerly a data analyst, to learn how to connect Claude to the company's external services. Before booking time for training, he needs to know what background and access the hire must have.

The fitting training is the Claude Academy course "Introduction to Model Context Protocol", which teaches building Model Context Protocol (MCP) servers and clients with the Python SDK. It lists four prerequisites:

- basic Python programming experience
- an understanding of async/await patterns
- familiarity with API concepts
- an Anthropic API key, for the chat application run in later lessons

The hire writes Python daily and has called APIs before, but has never used async/await. The manager assigns practice on those patterns first and arranges an Anthropic API key so that the chat application can run when the later lessons arrive.